When an application returns a tool result to the Claude API with thinking turned on, it should not rebuild the previous assistant message from the tool call alone. It sends back the complete `content` array exactly as the response delivered it, together with the tool result. Doing so satisfies a requirement of tool use with thinking: the API must receive the last assistant message's thinking content again. This practice is known as preserving `thinking` blocks, the content blocks that thinking adds to a response.